**My tool returns `tool_reference` blocks. Can I send some right away as a running result and add a short note beside them?**

Neither part works. On the Messages API, a call that returns `tool_reference` blocks accepts one result only. A running or late result with such a block in its `content` gets a 400 containing ``a `tool_result` that holds a `tool_reference` block``, even when it's the only block there.

If the call's first result triggered the error, wait until the tool has finished and send one final result in its place. That result should hold the `tool_reference` blocks and nothing else. Adding your note, or an image or document, beside them produces a different 400: `cannot be mixed with other content`.